Sessions in a screenwriting workshop tool run to hundreds of turns. The developer has two wishes for these Claude API conversations: shrink the old history, and stop uploading everything on each call. The first plan is to switch on both.

The two wishes may compete. Context editing clears older content on the server and compaction summarizes it, while a message thread lets calls after a conversation's first send only new messages. All serve the same long conversations, and a thread can exclude a lever that the workload needs. The thread's list of unsupported features shows whether it does.

Where it does, the developer measures the two as alternatives: one version with the thread, another with context editing or compaction, and prompt caching on in both. In a search across several latency levers, they belong to alternative combinations rather than to a single stack.